An entry on a privilege log may show business advice with a lawyer merely CC'd, which is an unambiguous case for dropping the privilege claim. Even then, Claude is told only to record a ❌ with a one-line reason and to leave the designation where it is. The mark recommends removal to the attorney and changes nothing in the log itself. Anthropic's claude-for-legal repository sets this limit in the privilege-log-review skill of its litigation-legal plugin, which bars removing designations on the skill's own assessment.